**A teammate refactored our agent and swears nothing meaningful changed, yet caching stopped paying off. What are the usual suspects?**

Look for edits that seem harmless. Claude's prompt cache needs the start of the prompt to be byte-for-byte identical to a recent request, so any of these can invalidate it silently:

- a tool that moved to a different position in the list
- a timestamp interpolated into the system prompt
- an edit to an earlier message

You don't have to guess among them. Cache diagnostics on the Claude API compares two consecutive requests and tells you whether they diverged in the model, the system prompt, the tools or the message history. Include the `diagnostics` object on each request, pass the prior response's `id` as `previous_message_id`, and fix the root cause in the area it identifies.